# Troubleshooting a Claude eval report with odd columns

These entries apply to the report built from a `/claude-api build-eval` run, which reads per-case rows from `results.jsonl` and settings from `.claude/hillclimb/<flow>/_state.json`.

**Every metric column shows dashes.** Several metrics are declared, but the rows hold a plain bool or number in `grade`. The report adapter looks for per-case scores in `grade` and in no other field. Change the runner to write a dict keyed by metric id, and fill in each declared id for each case:

```json
{"precision": 1.0, "recall": 1.0, "specificity": 0.0}
```

**The headline score never moves.** Check the order of entries under `metrics` in `_state.json`. The headline is the first entry with `kind: "binary"`, and the first entry overall if none is binary. If that entry is a format check that always passes, the Summary tab, the lite report, the trajectory file and `--verify` all follow a constant. Move the metric you care about to the top.

**Legend text ends in an ellipsis.** The full viewer's legend is narrow and cuts off long labels. Shorten each metric's `label` to 14 characters or fewer, and move units, qualifiers and definitions to `metrics.md`.

**Performance columns are full of zeros.** The full viewer matches its default columns by exact key name: `latency_s`, `tool_calls`, `web_searches`, and `usage` with `input_tokens`, `output_tokens`, `cache_read_input_tokens` and `cache_creation_input_tokens`. A key written as `latency` is not `latency_s`, so correct such names first. When the runner never tracked a default field, or the flow has different meaningful fields, add a `perf_fields` list to `_state.json` so the table displays what was measured.